**Browser sign-in worked, so why did Claude Code say it wasn't completed?**

*New here. I ran `/login`, finished signing in to our Claude apps gateway in the browser, and then got `Cloud gateway sign-in was not completed` with something about a TLS certificate mismatch. What happened?*

Claude Code pins the fingerprint of the gateway's TLS certificate. On the first request after sign-in, the gateway presented a certificate that didn't match that pinned fingerprint, so Claude Code kept no gateway credential and the session ended. Two causes are usual: several gateway replicas behind one address serve different certificates, or something on the network path intercepts TLS. Ask your administrator to serve one certificate for the gateway's hostname, then run `/login` again.